# Questions and answers on EFS for Claude Platform on AWS

**What is the status of Enterprise Frontier Safeguards (EFS)?**
EFS is in beta. Its availability falls under your agreement with Anthropic, for example the Commercial Terms of Service, the Service Specific Terms, and the Internal use only terms.

**Who stores the data on Claude Platform on AWS?**
You do. With EFS on this platform, you supply the storage, and your own access policies and audit logging apply to the data in it.

**Does Anthropic hold on to prompts and responses?**
Anthropic deletes them promptly after the relevant response has been generated and they have been written to your bucket.

**What do I provide storage for?**
There are three categories: Sealed Safety Data, Transcripts, and Safety Correspondence.

**Which category lets my team read a prompt and its response?**
The Transcript does. It is a readable copy intended for your team. Sealed Safety Data also contains prompts and responses, together with model reasoning, but in Anthropic's encrypted format.

**Will I find prompts in Safety Correspondence?**
No. That category never includes prompts or responses. It covers Safety Notices, the Safety Cases that your team reviews, and the Safety Case Responses that you send.

**What do I build if the bucket is on Amazon S3?**
In your cloud account you create the bucket, a key that encrypts it, and roles that Anthropic uses for access.